**Migration checklist: moving a self-hosted Claude Managed Agents server off the Claude API**

The inference provider is the service that answers a self-hosted Claude Managed Agents server's model calls. It defaults to the Claude API. Check these points before you configure a different one.

1. **Who receives the connection.** Only the Claude API gives the server a direct connection to Anthropic. Under Microsoft Foundry, the server connects to Microsoft Foundry, yet Anthropic continues to operate the model and process the calls.
2. **Core hosts.** The server needs the new provider and its own database. It also connects to the services that issue its credential for model calls, if that credential comes from a service, and to a cloud provider's model-listing service, if the provider lists models separately.
3. **ID headers.** On the Claude API, each model call carries up to three headers with server-generated IDs: `anthropic-managed-agents-session-id`, `anthropic-managed-agents-agent-id`, and `anthropic-managed-agents-environment-id`. No setting disables them there. Under any other provider, the server never sends them.
4. **Credential checks.** While the Claude API is the provider, the server asks it whether the credential is valid at startup and then every 60 seconds, unless `health.check_interval` is changed. The checks run no inference and omit the three headers.
5. **`User-Agent`.** Every model call and model-listing request keeps this header, which names the server software and version but not your deployment. Where it reaches Anthropic, as on Claude API and Microsoft Foundry calls, Anthropic can use it to count usage of self-hosted Managed Agents.
6. **`metadata.user_id`.** This body field goes to the Claude API, Microsoft Foundry, and gateways that accept the same requests as the Claude API. It is never sent to Amazon Bedrock, Claude Models on Google Cloud (Google managed), or a gateway that takes another request format.